The policy-diff skill in Anthropic's claude-for-legal repository tells Claude what to do after a user excludes something from a regulation-to-policy comparison. Claude hands a warning to the `gap-surfacer` skill: "This diff was scope-limited. Do not represent it as a complete compliance picture." It copies the scope-limitation banner, which discloses the exclusion, verbatim onto any gap tracker entry derived from the diff. It also notes what the exclusion means. The skill's example is that excluding vendor management makes the diff show "no policy addresses vendor management", which is worse than showing the gap.